**Finding vulnerabilities in code that is already written**

A developer who inherits a repository and wants its security issues found has two routes in Claude Code. For one file or directory, a request to Claude in the session to review it for vulnerabilities does the job. For the entire repository, a multi-agent scan goes deeper, and that comes from the Claude Security plugin. Whichever is chosen, the review examines checked-out code and does not test a live site or deployment. The `/security-review` command would skip anything beyond the current branch's changes.